Most tools on a Claude Managed Agents (beta) agent are best served by letting the server judge their calls, allowing some, denying some and asking you about others. The permission policy with this behavior is called `auto`, and it is the recommended choice for the majority of tools. When the agent runs on Anthropic-hosted Claude Managed Agents, no charge is billed for those checks.